**Q: On self-hosted Claude Managed Agents, I plan to allowlist a few domains and then blocklist some others on top of that. Will setting both lists work?**

No, you have to choose one. `web_tools.allowed_domains` and `web_tools.blocked_domains` can't be combined. With `web_tools.allowed_domains`, agents are limited to the domains that you list plus their subdomains, so listing `example.com` also covers `docs.example.com`. With `web_tools.blocked_domains`, the domains that you list are blocked. Pick the allowed list when agents should read only a known set of sites, and the blocked list when you want to exclude particular ones. Either setting applies to every agent on the server after you apply the change, and adding either also turns on web tools.